**Mid-session tool updates and multiagent threads**

A mid-session tools update that changes `allowed_domains` or `blocked_domains` reaches all threads of a Claude Managed Agents (beta) multiagent session. Each thread applies the new lists for `web_search` and `web_fetch` from its next turn. One thing is left untouched: the own lists of any agent in the `predefined_agents` list of `subagents`. Those remain as the agent's definition set them when the session was created. The update is made while the session is idle.